A solutions architect disagrees with a call made by the person looking after one component of the Model Context Protocol (MCP). He believes it conflicts with where the protocol is heading and asks whether anyone can overrule it.

SEP-932, a Specification Enhancement Proposal created on 2025-07-08, gave that power to the Core Maintainers. They can veto decisions made by Maintainers, the people responsible for specific components, and they do so by majority vote.

Core Maintainers were required to have a deep understanding of the MCP specification, and they were made responsible for protocol evolution and project direction. Under SEP-932 they meet bi-weekly for decisions, and current members are listed in the project's governance documentation, where the architect can look them up. SEP-932 is a Final, historical record, so changes after its finalization are not captured in it.